**`--workdir` values by operating system**

`--workdir`, a flag of `ant beta:worker poll`, chooses the working directory of the Claude Managed Agents self-hosted worker (beta). Leave it out and the current directory is used. Linux hosts should use `/workspace`, where Anthropic's cloud sandboxes keep skills and repositories:

```bash
sudo mkdir -p /workspace && sudo chown "$USER" /workspace
ant beta:worker poll --workdir /workspace
```

macOS has a read-only root volume, so pass `~/workspace` instead. If the agent uses skills, put that directory's full path in its system prompt.